**Tool approval for Claude artifacts that use connected apps**

The approval step for a Claude artifact appears the first time the artifact needs one of your connected apps. Claude lists the apps and tools it will use and asks you to approve them. You can switch individual tools off, and that choice persists for later uses of the same artifact. An organization setting changes this: a tool marked "Needs approval" prompts you each time an artifact uses it, unless "Always allow" is offered and you pick it. Artifacts connect to apps on Pro, Max, Ultra, Team, and Enterprise plans, on web and desktop.